An administrator at a design agency turned on the company's Claude Code plugin for everyone by listing its id in managed settings. Staff downloaded it from a marketplace. He is puzzled that its hooks get no special treatment.

According to the sec-default README in Claude Code, a plugin counts as one that managed settings install only when it is read in place from a folder those settings name. A plugin the settings merely enable by id, loaded from a copy on the person's machine, is not treated as the organization's, for its hooks or for its writes. That covers a marketplace download and the person's own folder under that id. For the plugin's hooks to count as organization-defined, and so start from the environment as it stood before a person's plugin's writes, it must be read in place from a folder the managed settings name.